Dana, an operations analyst at a publishing house, keeps a spreadsheet of Claude projects scheduled for removal. Her script fires off several requests and collects the replies, and she needs to tick off the right row for each reply. Until now she has matched them by the order in which they were sent, which is easy to get wrong.

The Delete project endpoint of Anthropic's Compliance API, `DELETE /v1/compliance/apps/projects/{project_id}`, names the removed project in its response. The string field `claude_project_id` holds the ID of the Claude project that was deleted:

```json
{
  "id": "id",
  "claude_project_id": "claude_project_id",
  "type": "claude_project_deleted"
}
```

Dana reads `claude_project_id` from each successful reply and looks up the row with that ID. The response also has an `id` field with the same value, but it is deprecated, so she ignores it.